**Avoiding plausible-looking citations and unsupported claims**

Two weaknesses threaten a drafted legal memo: citations that look right but cannot be checked, and sentences with nothing behind them. Prompt wording in Claude Cowork addresses both. Demanding a citation for each proposition exposes any sentence that lacks one. Directing the search toward authoritative content yields citations a reviewer can verify, and that is done by naming the research provider with the words "via Thomson Reuters."